Brex's AI approach, built on Claude in Amazon Bedrock, enables finance teams to focus on exceptions rather than reviewing every expense. Anthropic's case study on Brex describes the result as a trust-based system that scales. Brex Engineering Manager Tim Foster put it this way: "We would rather have people review by exception rather than review as the default."